**Reusing a course map format next semester**

A teacher who found the prerequisite graph useful for one course may want an identical kind of map for another, for example the class scheduled for the following term. The format can be carried forward for that purpose. The step is a request in the chat: ask Claude to convert the dependency-map format it used for the syllabus into a skill.